**How many intent categories is too many for one ticket classification prompt on the Claude API?**

Start looking at alternatives at 20 or more. An intent is the label a ticket receives, such as Refund Requests or Order Status. More classes call for more examples, and a prompt that has to carry all of them can become unwieldy.

One alternative to consider is a hierarchical system built from a mixture of classifiers. It takes two steps:

1. Arrange the intents in a taxonomic tree, with broad categories at the top and specific intents beneath them.
2. Create classifiers at every level of that tree, so each ticket is routed in a cascade from broad to specific.

Multiple classifiers can increase latency, and Anthropic recommends Haiku, the fastest model, for this setup.